Which sessions could lose their files? A product manager at a grant-writing tool asks this before approving a rollback, because agents produced draft proposals all week.

In self-hosted Claude Managed Agents, the files live in each session's `/workspace` directory, and the answer depends on the kind of rollback:

- In a database restore, the sessions at risk are those created since the backup.
- In a redeploy of 0.16.x or earlier, they are all the sessions that ran after the upgrade, whenever they were created.

The team saves the `/workspace` files that it wants to keep as one `.tar` file for each session. In a restore, this has to happen before the sandboxes start. That step permanently deletes the `/workspace` files of sessions created since the backup, even with idle cleanup turned off.